`user.tool_confirmation` covers all three tool kinds in Claude Managed Agents (beta): agent tools, MCP tools and custom tools. Send it to approve or deny a call whenever a permission policy requires confirmation. To see how a prebuilt or MCP tool call was evaluated, inspect its `agent.tool_use` or `agent.mcp_tool_use` event. Both carry `evaluated_permission`, and they usually carry `evaluation` too, so code should tolerate a missing `evaluation`.